**`single-loop/PLAN.md` in the single-agent-loop-kit audit**

`single-loop/PLAN.md` is the plan file that Claude writes during Step 0 (Audit) of the skill in Anthropic's single-agent-loop-kit repository. Claude creates it by copying `templates/PLAN.md` to `single-loop/PLAN.md`, then fills in every section with two exceptions. "Evals" is left for step 1 of the skill to fill in. "Changes" is completed gradually, as each change is made. The plan covers how a router and its subagents move toward one agent loop.